An agent that researches travel itineraries is supposed to get a second opinion from a stronger model before it settles on a route. The team tried to require that consultation on the request, and the Claude API answered with a `400 invalid_request_error`.

They are using the advisor tool (beta) on the Messages API, where an executor model does the work and consults an advisor model. Forcing the call through `tool_choice` fails when the executor rejects forced tool use or the request uses manual extended thinking. The fallback is to prompt for the call. With an Opus executor, the team should follow Anthropic's prompting guidance for increasing advisor calls on Opus executors. Other executors get the mid-conversation nudge, a short reminder sent as another user message when no call has happened yet. A prompt doesn't guarantee a call, so the team should measure how often their executor makes one.